**Q: I'm brand new to connectors in Claude and I don't want to fiddle with settings. What happens if I just leave things alone?**

You'll be in **Auto**, the default mode of Claude's Tool access setting, which governs how connectors (the services you've connected) are loaded into a chat. In Auto, Claude looks at what you're working on and decides dynamically which connectors to load. Auto is the best starting point for most users, so leaving it alone is a sensible choice. Should your needs change, the same setting offers two other modes, Always available and On demand, and you can switch a conversation to either at any time.